`upstream.allowed_ips` sets the address ranges that the proxy of an MCP tunnel on Claude Platform (research preview) may dial when reaching upstream MCP servers. Setting it replaces the RFC1918 default; it doesn't extend it. The list therefore has to include the private ranges your other upstream servers use, for example:

```yaml
upstream:
  allowed_ips:
    - 10.0.0.0/8
    - 172.16.0.0/12
    - 192.168.0.0/16
```